**The `mode` input after the beta**

`mode` is an input from the beta version of the Claude Code GitHub Action (`anthropics/claude-code-action@beta`). When you upgrade a workflow to `@v1`, remove it. The v1 action detects the mode automatically, so the workflow no longer has to declare one. Removing `mode` is the second upgrade step, coming after the change from `@beta` to `@v1` in the `uses` line.